A mention of `@Claude` that returns a notice or nothing at all, in a channel of a paired Slack workspace, can mean that the channel is on the retired earlier Claude in Slack. An admin corrects this by choosing **New** for **Claude Tag version** on an **Advanced** tab. That tab is the channel's own, or the workspace page's when the channel inherits its setting. The value being replaced is labeled **Legacy (disabled)**.